**Identity overrides in `otlpResourceAttributes`**

`otlpResourceAttributes` can override either identity attribute in the OpenTelemetry export of Claude Desktop on third-party (3P). A static `enduser.id` takes precedence over the signed-in user's identity, and it is still sent when `endUserAttribution` is `false`. A static `process.owner` replaces the operating-system login name. For example:

```json
{"enduser.id": "kiosk-01", "process.owner": "shared-device"}
```